**Where supporting files go in a Claude skill**

An author who bundles extra material with a skill for Claude sorts it by kind. Templates, fonts and icons that are used in output belong in `assets/`. Executable code, such as Python or Bash, goes in `scripts/`. Documentation meant to be loaded only as needed has its place in `references/`. According to Anthropic's guide to building skills for Claude, none of these three directories is required; they sit in the skill folder beside the mandatory `SKILL.md` file.